A biostatistician wants to estimate whether a registered trial will hit its primary endpoint, but her laptop also holds years of unrelated project folders. She wonders how much of her machine an automated forecast could touch.

The clinical-trial-forecast skill, from Anthropic's anthropics/life-sciences GitHub repository, uses agents that write code and run it on her computer. That code executes inside the Claude Science sandbox. According to the skill's README, two things limit what it can do: the sandbox itself and the folders she grants. The advice that follows is to grant the run folder only, meaning the folder she created for this trial, such as `~/trial-forecast`. When the app asks for that folder, she chooses Read & write. She then stays nearby for the first few minutes and refuses any other folder or website she did not expect.